**Comparing automakers' operational efficiency with Claude**

Suppose the goal is to compare operational efficiency at Tesla (TSLA), Ford (F) and GM. Two metrics serve that purpose, automotive revenue and gross margins, and the last 4 quarters is the period to cover. A prompt to Claude that lists only those metrics, that window and the stated purpose is a focused request. An unfocused one, asking for all financial data on the three companies, risks thousands of data points with many unrelated metrics mixed in.